**Is OpenAPI's `nullable` safe in a Claude structured outputs schema?**

*Our schemas are exported from OpenAPI and contain `nullable`. Claude Haiku 5.5 accepts them without complaint, so I figure the keyword is officially fine.*

Acceptance on that model doesn't carry forward. `nullable` comes from OpenAPI and isn't part of JSON Schema. Claude Mythos Preview and models with version 5.5 or lower accept most such nonstandard keywords in structured outputs schemas, but later models return an error for them. A schema that passes today can fail when you switch models, so don't depend on these keywords.

To allow `null` in JSON Schema terms, write a type array such as `"type": ["string", "null"]`. On the earlier models, that counts toward the limit of 16 union-type parameters per request.